For an export of Artifacts that must be complete as of a point in time, wait until publishing activity quiesces and then enumerate the list again. The second pass matters because a newly published Artifact does not necessarily appear at the end of the list: it can fall behind the pagination cursor and be skipped. This follows from the sort order of the Claude Compliance API's `GET /v1/compliance/apps/code/artifacts`, which uses the Artifact identifier instead of creation time.